**Outcome of the Claude Cookbook's "all-three" run**

The "all-three" run in the Claude Cookbook's context engineering guide (March 20, 2026) had tool-result clearing, compaction and the memory tool active together on the Claude API, with beta flags enabled. Its research agent read eight review files about model organisms and completed in 13 turns. Peak context was 169,938 tokens, final context was 13,749 tokens, and 10 context events were logged, counting clearing and compaction activations. The triggers behind these results were tuned for demonstration rather than production.

```
completed: 13 turns, peak ctx 169,938, final ctx 13,749, 10 context event(s)
```